Ticking a box or picking an option in a fillable PDF means setting the field to a specific value, and Anthropic's pdf skill reports those values per field. Checkboxes list one value to check them (`checked_value`) and one to uncheck them (`unchecked_value`). Radio groups list `radio_options`, each with a `value` and the button's `rect`. Multiple choice fields look like this:

```
"choice_options": [
  {
    "value": (set the field to this value to select this option),
    "text": (display text of the option)
  },
  // Other choice options
],
```

All of these properties come from `extract_form_field_info.py` in the anthropics/skills repository.